Handing clips to a new owner in Zoom Clips is listed under a single OAuth scope, `clips:write:transfer_owner:admin`. Checking how the transfer task stands has its own read scope, `clips:read:transfer_task_status:admin`. Both end in `:admin`, and no unsuffixed version is given for either endpoint. The listing comes from `granular-scopes.md`, the reference on Zoom's granular OAuth scopes that belongs to the Zoom plugin in Anthropic's knowledge-work-plugins GitHub repository.